Every Monday, real estate agent Priyanka asks herself the same thing: which past clients has she let go quiet, and whose important date is coming up? She would rather not have the two jumbled together.

The reach-out skill of the Bondery plugin for Claude shows who to contact this week. Bondery is a personal relationship manager, and its marketplace listing says reach-out produces two separate lists. One holds overdue keep-in-touch contacts, the people she is late in contacting. The other holds upcoming important-date reminders. Since the lists are kept apart, Priyanka can tell a lapsed relationship from an approaching occasion. The skill is marked read only, so it shows her the names and the contacting itself remains hers to do.